# Design note: strict inputs or sandbox callers for a user-defined Claude API tool

An inventory assistant built on the Claude API has two user-defined tools: one updates a stock count and the other looks up items. The first draft gave both tools strict tool use and access from code execution. That pairing isn't allowed.

**The constraint.** Optional tool properties generally combine, with two exceptions. A user-defined tool with `strict: true` can't name a code execution caller in `allowed_callers`, and a tool with `defer_loading: true` can't also have `cache_control`. The first exception drives this design.

**The properties involved.** `strict` makes tool names and inputs conform to the tool definitions. It works on all tools other than `mcp_toolset`, `computer_toolset_20260801`, `browser_toolset_20260801` and the wait tool. `allowed_callers` is an array of permitted callers. `"direct"` means that the model calls the tool in a `tool_use` block, and `"code_execution_20260120"` means that code in a sandbox of that version or later can call it. The values can appear together, and leaving out the property gives `"direct"`.

**Decision for the update tool.** Inputs should match the definition, so the tool gets strict mode. It omits `allowed_callers` and keeps the direct default:

```json
"strict": true
```

**Decision for the lookup tool.** Lookups are meant to run from sandbox code, so this tool gives up `strict: true` and lists only the code execution caller:

```json
"allowed_callers": ["code_execution_20260120"]
```

With `"direct"` absent from the array, Claude is guided to use the lookup tool solely from within code execution. Adding `"direct"` would permit both routes, and `strict: true` would still be unavailable.